**The update of our agent to a new model went through fine, yet sessions report `session.error` once they call the model. What might we have missed?**

Check data retention. In Claude Managed Agents (beta), a workspace that lacks the retention the new model requires can still update the agent successfully. The problem shows up later, as a `session.error` event when a session calls the model. A successful update therefore doesn't prove that the workspace meets the requirement.

Confirm three things about the workspace before you change `model`: it can use the new model, its rate limits for that model are high enough, and it meets whatever data retention requirement the model has.